**Why an upgrade to a newer Claude model can rank badly or cost more**

A team comparing Claude models on its eval may see a misleading ranking, or a higher bill after switching, if the prompt is dated. The reason is that newer Claude models take old instructions more literally than the older models they replace. A prompt audit should come ahead of the comparison, so that the models are not judged under those leftover instructions, known as legacy prompt scaffolding.